A volunteer who maintains software for a community group has a Zoom chat app that receives events, and now he wants it to fetch the list of channels the user belongs to. The Rivet getting-started pattern in the Zoom plugin, part of Anthropic's knowledge-work-plugins repository, shows this as a common extension: making Zoom API calls through Rivet's typed wrappers on the client's `endpoints` property.

```javascript
const channels = await teamchatClient.endpoints.chatChannels.listUsersChannels({
  path: { userId: "me" },
});
```

`teamchatClient` is the Zoom Rivet `TeamChatClient`, and `listUsersChannels` under `chatChannels` takes a `path` object with `userId` set to `"me"`. The same pattern requires the app to include all scopes its `endpoints.*` calls need, so he adds the scope for this call in the Marketplace.